**Q: Got a 503 with `cmek_context_unavailable` while creating a Skill on the Claude API. Is something wrong with my files?**

This code points to the workspace's encryption settings, not to the files you uploaded. When the Claude API's Create Skill endpoint, `POST /v1/skills`, responds with HTTP status 503 and `error.details.error_code` is `cmek_context_unavailable`, the workspace's encryption settings could not be read, and the request was refused for that reason. The recommended action is to retry in a few minutes. Don't confuse it with `cmek_key_disabled` or `cmek_key_network_blocked`, which the same endpoint can also return; those two arrive with HTTP status 400, while `cmek_context_unavailable` arrives with 503.